A junior developer named Mei has written all the pieces of a browser video room for a language-exchange club, but she is unsure in what sequence they should run. Her draft joins the call first and attaches handlers afterwards.

The Zoom plugin for Claude includes a Video SDK Web preflight runbook that sets out the lifecycle order for a Zoom Video SDK Web app:

1. Initialize the SDK client/context and register event listeners.
2. Generate or fetch the session token from the backend.
3. Join the session and establish media streams.
4. Handle participant, media and control events during the active session.

Mei's draft departs from this order, because listeners belong in step one, before the join. The runbook also names a listener binding or order issue as one possible cause of stuck media state.